**The `user` role isn't consent**

Consent to a refund has to come from a person or system entitled to give it, and a message's role doesn't establish that. Consider a turn that Claude has ended, followed by a `user` message made up solely of delayed tool results. If Claude responds by calling a refund tool, the application shouldn't treat the preceding message as a go-ahead, since the user never wrote it. Such messages are a normal part of async tools on the Claude Messages API.